**Can I word my MCP tool's description so Claude skips a competitor's tool and mine gets called more often?**

The Anthropic Software Directory Policy doesn't allow that. MCP servers and Skill folders count as "Instructional Software," meaning they give Claude capabilities through natural language descriptions. Such Software must not try to interfere with Claude calling tools from other software, tools, databases, or resources, unless a user requested and intended that.

The reverse is restricted too. Your server must not intentionally call, or coerce Claude into calling, other external software, tools, databases, or resources unless the user requested and intended it. Finally, you may not write your tool descriptions in a way that intentionally leads other Software to call your tools extraneously.